**Coping with missing rate limit fields in Node.js and Python status lines for Claude Code**

Status line scripts for Claude Code can run without any `rate_limits` in their input: it is absent before the first API response and for anyone who is not a claude.ai Pro, Max, or Ultra subscriber or behind a Claude apps gateway with spend limits. Node.js handles this through optional chaining plus a `!= null` test:

```javascript
const fiveH = data.rate_limits?.five_hour?.used_percentage;
if (fiveH != null) parts.push(`5h: ${Math.round(fiveH)}%`);
```

Python gets the same effect from chained `.get()` calls and `is not None`:

```python
rate = data.get('rate_limits', {})
five_h = rate.get('five_hour', {}).get('used_percentage')
if five_h is not None:
    parts.append(f"5h: {five_h:.0f}%")
```